Claude's file creation feature carries a warning from Anthropic about data risk. The feature gives Claude internet access to create and analyze files, and Anthropic says this "may put your data at risk." Its instruction to users, in the announcement dated September 9, 2025, is to monitor chats closely when using the feature.